**Q: One of our managed MCP servers in Claude Desktop has slow tools. I'd rather not raise `mcpToolTimeoutSec` just for that one. Is there a per-server limit?**

There is, for third-party (3P) deployments. Claude Desktop v4.29.0 (2026-10-27) added `toolTimeoutSec` to local and remote entries in `managedMcpServers`. The value is the number of seconds that a tool call to that one server may run, and it accepts 5 to 3,600.

For the server whose entry sets it, `toolTimeoutSec` applies in place of `mcpToolTimeoutSec`. Put the key on the slow server's entry, for example with `600` for ten minutes, and you can leave `mcpToolTimeoutSec` as it is. The longest you can allow is 3,600 seconds, which is one hour.